`expression` in a Claude Managed Agents deployment schedule (beta header `managed-agents-2026-04-01`) is standard POSIX cron with five fields: `minute hour day-of-month month day-of-week`. It is paired with `timezone`, an IANA identifier such as `"America/Los_Angeles"`. Matching uses literal wall-clock time, so this schedule fires at 8:00 PM local time under both EST and EDT:

```json
{
  "type": "cron",
  "expression": "0 20 * * *",
  "timezone": "America/New_York"
}
```